**Q: I want to evaluate Claude on my task, and I've always figured the prep work comes down to writing test cases and a strong prompt. Is that how the Claude Cookbook RAG guide's evaluation frames it?**

Only half of that matches. The evaluation set in the Claude Cookbook's Retrieval Augmented Generation (RAG) guide, published July 2, 2024, names two preparation steps for evaluating Claude: developing your test cases, and reviewing Anthropic's guide to developing test cases.

Your version is the same one that a generated answer gave in the guide's recorded run. It listed "develop your test cases" and "build a strong input prompt." The judge model, Claude 3.5 Sonnet, marked it incorrect because it dropped the step of consulting Anthropic's guide and substituted a step the reference answer didn't include.